Claude's text reply may be cut short by the token limit on a turn where no tool was called. The beta tool runner in the TypeScript SDK finishes its loop at that point, and the shortened text becomes the final message it returns. The message shows `stop_reason` `max_tokens`, which code can read to tell that the answer is incomplete.

```typescript
const message = await messageStream.finalMessage();
const textWasCut =
  message.stop_reason === "max_tokens" &&
  !message.content.some((b) => b.type === "tool_use");
```